**Q: My handler executes each subagent call as soon as it shows up on the primary stream. Any trap in that?**

Yes: check first whether the call already has a result. In a Claude Managed Agents (beta) session with async tools, a subagent's call that waits on you reaches the primary thread's stream immediately. A result that the server writes for it appears on the subagent's stream.

If the server closes the call or you deny it, a copy of the error result also appears on the primary stream, and that copy can arrive before the call's own event. Don't start a call that already has a result. The copy isn't guaranteed either, because the call might get none if the subagent's thread is archived.